Priya runs a small market-analysis team whose assistant calls a tool that gathers sources and writes a report. The job runs long, and her analysts keep asking whether anything is happening at all. She wants them to watch the work unfold on screen.

Logging and progress notifications in the Model Context Protocol (MCP) fit this need. They let an MCP server send updates while a long-running tool operation is still in progress, so users get real-time feedback in the form of progress bars, status messages and detailed logs. With the Python MCP SDK, the tool sends text through `context.info()` and numeric progress through `context.report_progress()`. The client application then registers callback functions that receive the updates and display them to Priya's analysts.